Giving a workspace its own AWS KMS key on Claude Platform on AWS changes one more setting besides the encryption key. The attach step of CMEK (customer-managed encryption keys) enables a second feature for that workspace if it wasn't enabled before, and there is no way to disable it afterward. That second feature is Access Transparency.